A Zoom Server-to-Server (S2S) OAuth access token is valid for 1 hour, and no refresh token is issued with it. When the token expires, the app simply requests a new one. The OAuth flows guide in the Zoom plugin, a partner-built Claude plugin in anthropics/knowledge-work-plugins, recommends caching the token with a TTL (time to live).